Yesterday afternoon Claude Code handed part of Fatima's work to a subagent, a helper that takes on a piece of the task, which traced a date bug in her clinic-scheduling app. The subagent finished, dropped off the task list, and Fatima has since restarted Claude Code. Now she has a follow-up question for it.

Claude Code 2.1.319 added an "Earlier in this session" row to the `/tasks` command. She types:

```
/tasks
```

The "Earlier in this session" row lists finished subagents. From there she can reopen the one that traced the bug and send it a message. This works even after a subagent has left the list, and even after a restart, which are both true in Fatima's case.